**The regulatory-legal setup wants to know what my company does. Do I have to write an essay?**

You don't. The `/regulatory-legal:cold-start-interview` skill in Anthropic's claude-for-legal repository accepts a link to your company website, your "about" page, your Wikipedia article or your latest 10-K, and Claude extracts what it needs. You can instead give one sentence covering what you sell, to whom, and how: direct sales, channel, marketplace or subscription. The skill calls this "the single most important context," on the grounds that the playbooks of a SaaS vendor, a hardware distributor and a services firm are completely different. The answer also indicates which regulators plausibly belong on your watchlist, the list of regulators the plugin monitors.